**Q: Plugin sharing in Claude is still a limited preview, isn't it?**

No. Anthropic's Claude changelog entry "You can now share plugins" describes plugin sharing as generally available on Team and Enterprise plans in Claude apps. Those are the two account types the entry lists for the feature. Whether you can use it on a given day still depends on your organization's settings: sharing a plugin with specific people follows the skill sharing setting, and sharing with groups on Enterprise requires an admin to turn that on. The plugin must also be one that you uploaded or created.